**Dynamic filtering in web search**

Dynamic filtering is a behavior of the web search tool in the Messages API. Claude runs code that filters the search results, and only the relevant content reaches the context window. The practical effect is lower token use on search-heavy requests. It is on by default for Claude 4.6 and later models when the tool version is `web_search_20260209` or later.